**Preventing DNS rebinding against a remote MCP server**

DNS rebinding prevention is the reason that Anthropic's `build-mcp-server` skill (in the `mcp-server-dev` plugin) gives for one item on its deployment checklist for remote streamable-HTTP servers. According to the skill, the measure is a MUST in the MCP spec, so it is a requirement and not an option. The measure itself is validation of the `Origin` header on requests to `/mcp`, the path where the server handles MCP traffic.